**Python example, please: drop one group's plugin install setting and log what was dropped.**

With the Anthropic Python SDK and the Claude Enterprise Plugins API, call `remove` with the group ID first and the plugin as a keyword. The plugin must be organization-owned, and the key needs the `write:plugins` scope.

```python
client = anthropic.Anthropic()

removed_setting = client.organization.plugins.installation_settings.remove(
    "rbac_group_01F3xQqQzXyWvUtSrQpOnMlK",
    plugin_id="plugin_01Hq3vX8kZcN2mB7pR4tY9wL",
)

print(f"plugin_id: {removed_setting.plugin_id}")
```

The response has the type `plugin_installation_setting_deleted`. It carries no `id`, so log the pair `plugin_id` and `target`, which together identify the setting. Here `target` is `{"type": "rbac_group", "rbac_group_id": "rbac_group_01F3xQqQzXyWvUtSrQpOnMlK"}`. Had you removed the organization-wide setting, it would be `{"type": "organization"}`.